**Q: Am I remembering correctly that the Canopy spec only wants list virtualization once a backlog passes 100 items?**

That is correct. The Canopy build plan in Anthropic's archived `riv2025-long-horizon-coding-agent-demo` repository says to virtualize very long backlogs with `react-window` if they have more than 100 items.

Its other performance guidance starts with React Query, used for caching, background refetching and optimistic updates. Large lists get paginated if needed, though the plan notes the board is unlikely to need it. Search input is debounced by 200ms. Expensive calculations such as sprint velocity are memoized, and heavy components such as charts are lazy loaded.